The skills of the S&P Global Plugin are plain markdown files that need no special formatting or tooling. Any AI platform that supports custom instructions, system prompts or knowledge file uploads can use them. The mechanism varies, but the principle is to load the skill content so the model has it as persistent context: paste it into the system prompt or persistent instruction layer, or upload the file where file-based knowledge retrieval is supported.